The **Allow direct messages** toggle in the Claude Tag admin settings should stay off at a healthcare organization. Claude Tag is the Claude app that works in Slack. When a member who has connected a Claude account sends it a one-to-one direct message, Claude works on that member's own Claude account and can use the member's claude.ai connectors, such as email or calendar. Those personal connectors form a route to tools outside Slack that is separate from the organization's Claude Tag connectors, and they may hold protected health information.